**When to ask the person to try the approval again**

Suppose someone comes back from the approval page of Claude Platform OAuth, which is in beta, with an error on your redirect URI. If processing broke down at `auth.claude.com`, invite them to make another attempt; the `error` parameter in that case is `server_error`. If the person said no, or can't give approval for this request, the cause lies with the approval itself, and the value you receive is `access_denied`.